**What is "list cost" in Claude Managed Agents? Is it just what shows up on my invoice?**

It's a separate number. In Claude Managed Agents (beta), list cost is the running dollar total of everything a session consumes, and the platform prices it continuously at public list rates. A session budget, the optional hard spend ceiling you set when creating a session, is compared against that total.

Your contracted price plays no part in the comparison. If your organization has negotiated discounts, the session still reaches its cap when the list-price total gets there, so the spend you are billed might be lower than the cap you set.